Flask's `request.get_data(as_text=True)` returns the request body without parsing it as JSON, which is what `client.beta.webhooks.unwrap()` (Python SDK, beta) needs to verify a Claude Managed Agents webhook.

```python
event = client.beta.webhooks.unwrap(
    request.get_data(as_text=True),
    headers=dict(request.headers),
)
```

Avoid Flask `.get_json()` here, and Express `.json()` in an Express app. JSON that is parsed and re-serialized has different bytes, which breaks the MAC (message authentication code) that the signature check relies on.